At a design agency, the Owner stopped channel members from rewriting Claude's guidance after too many people changed it in #client-briefs. Now Priya, the account director, needs to update that guidance, and the Owner doesn't want to reopen editing to everyone.

Claude Tag's channel manager role fits here. On the Enterprise plan, a channel manager is a member of the Claude organization who sets up Claude in specific Slack channels without the Owner role. A channel manager can edit channel instructions even when the scope's **Channel member edits** setting is **Block**.

So the Owner leaves **Channel member edits** on **Block** and adds Priya as a manager of #client-briefs, using **Add managers** on the channel's page under **Claude's access > Channels**. Priya has to be a member of the channel in Slack.